A server receiving a `prompts/get` request under Model Context Protocol (MCP) version 2026-07-28 can read which protocol version is in use, which client is calling (its name and version), and what that client is capable of. These details arrive under three keys that all begin with `io.modelcontextprotocol/`, namely `protocolVersion`, `clientInfo` and `clientCapabilities`, and the object holding them inside `params` is `_meta`:

```json
{
  "io.modelcontextprotocol/protocolVersion": "2026-07-28",
  "io.modelcontextprotocol/clientInfo": { "name": "example-client", "version": "1.0.0" },
  "io.modelcontextprotocol/clientCapabilities": { "elicitation": {} }
}
```